Not every Compliance API integration authenticates with a key such as a Compliance Access Key or an Admin API key. In two environments, the platform's own credentials take the place of a key for Compliance API calls. Those environments are Claude Platform on AWS and Claude Models on Google Cloud (Anthropic managed).